**I want to edit the JavaScript in a dashboard from the data plugin's `/build-dashboard` skill. How is it organized, and does filtering run the same render calls as startup?**

Nearly the same, with two differences. The base template in Anthropic's anthropics/knowledge-work-plugins repository embeds data in a `const DATA` array and passes it to a `Dashboard` class, which keeps `rawData`, `filteredData` and `charts`. Startup and filtering look like this:

```javascript
init() {
    this.setupFilters();
    this.renderKPIs();
    this.renderCharts();
    this.renderTable();
}

applyFilters() {
    // Filter logic
    this.filteredData = this.rawData.filter(row => {
        // Apply each active filter
        return true; // placeholder
    });
    this.renderKPIs();
    this.updateCharts();
    this.renderTable();
}
```

Both methods call `renderKPIs()` and `renderTable()`. Only `init()` calls `setupFilters()`, and `applyFilters()` uses `updateCharts()` where `init()` uses `renderCharts()`. Each time filters are applied, `filteredData` is recomputed from `rawData`.